`filters.assetClassNames` is the `upsertRule` field that receives a rule's asset class condition in the `tres-erp-rule-suggestions` skill of the TRES Finance plugin. The skill fills it from `conditions.asset_class` in `rules.json` and enriches each entry with `id`, `symbol` and `isVerified`, all taken from `erp.assetClassNames`. The `id` has the form `Name#verified` or `Name#unverified`. An enriched entry in the skill's example input looks like this:

```json
"assetClassNames": [{"id": "Ethereum#verified", "name": "Ethereum", "symbol": "ETH", "isVerified": true, "assetClassId": null}]
```